Testing an audio device in the Zoom Video SDK for Windows is the purpose of `IZoomVideoSDKTestAudioDeviceHelper`. Share settings are handled by `IZoomVideoSDKShareSettingHelper`, video settings by `IZoomVideoSDKVideoSettingHelper`, and audio settings by `IZoomVideoSDKAudioSettingHelper`. The partner-built Zoom plugin, found in Anthropic's anthropics/knowledge-work-plugins repository on GitHub, lists these four classes in its Windows API reference as the SDK's settings helpers.